**Worked puzzle: heavy usage, almost no cost**

An analyst compares two reads from Claude Platform's Usage and Cost Analytics API (beta) for one model in a Console organization. `/v1/organizations/analytics/usage` shows a large token volume, and `/v1/organizations/analytics/cost` shows very little. She tests four explanations.

**Were the filters different?** She used the same `models[]` value on both reads, which is valid because every filter applies to both endpoints. Had this been a Claude Enterprise organization, an `api_key_id`, `workspace_id` or `service_tier` filter would have silently matched nothing.

**Were the periods different?** Slightly. The usage read had `1d` buckets and the cost read had no bucket width. Range ends round down to the UTC bucket boundary in the first case and to the hour in the second. She moves both ends of both reads to UTC midnight, which neither read shifts. The gap remains.

**Were the units misread?** No. She had treated `amount` correctly as a decimal string in cents, after discounts and before credits, next to `list_amount` for list price.

**Which tier served the traffic?** Grouping usage by `service_tier` settles it: most rows say `"priority"`. Requests covered by a Priority Tier commitment are counted as usage but contribute zero token cost on `/cost`, and the commitment fee is not part of the data. The legacy `cost_report` omits Priority Tier costs as well.

For the amount actually billed she turns to the invoice, since analytics figures can be revised even for closed months.